**Q: My Zoom skill draft is getting long. I recall a 500-line ceiling on the main file, with the overflow going into a subfolder. Is that correct?**

That's correct. The skill format guidelines for the Zoom plugin in anthropics/knowledge-work-plugins say to keep `SKILL.md`, the entrypoint file of each skill directory, under 500 lines, and to move details into `references/`. A second limit governs how deep that material can go: the maximum is 3 directory levels, as in `skill/references/file.md`. So a long draft should be split into a `SKILL.md` below 500 lines plus files placed in `references/`, without nesting deeper than that example path.